Two colleagues at a video-streaming company left a planning meeting believing they had agreed to "host the agent ourselves." One then sized machines for running the agent's commands. The other began planning to operate an entire service.

Both readings exist in Claude Managed Agents, Anthropic's beta agent harness, which offers two kinds of self-hosting:

- **Self-hosted sandboxes** put execution on infrastructure you control. They are meant for compliance or data-residency requirements. This is set in the environment, the configuration for where sessions run, by choosing a self-hosted sandbox in place of an Anthropic-managed cloud sandbox.
- **Self-hosted Claude Managed Agents** runs the whole Managed Agents service on your own infrastructure.

The first colleague was describing self-hosted execution, and the second a self-hosted service. Their plan needs to name which of the two it means.